Priya, a freelance developer, asked Claude Code to sweep her client's codebase for bugs with dozens of helpers working at once. By the afternoon her plan's usage had dropped much faster than on days when she simply chatted through a task, and she wondered whether something was broken.

Nothing was wrong. She had run a dynamic workflow, a JavaScript script that Claude writes to orchestrate many subagents in the background. Because a workflow spawns many agents, one run can consume meaningfully more tokens than working through the same job in conversation. Those tokens are not separate from her allowance: workflow runs count toward her plan's usage and its rate limits. When Priya chooses between a workflow and an ordinary conversation in Claude Code, she should expect the workflow to be the heavier draw on her plan.